An operations director reviewing several sites asks what the morning page is assembled from, and whether its comparison with last week rests on saved history.

In Anthropic's Claude for Manufacturing plugin, the morning-plant-pulse skill builds its Operations page from `pulse_model.json`, which the engine `pulse_compute.py` writes. The file has twelve keys: `context`, `freshness`, `normalizations`, `today`, `periods`, `downtime`, `data_problems`, `exceptions`, `lockout`, `diagnoses`, `week_over_week` and `checks`.

Two page rules bear on her questions. Every assumption held in `context`, such as an assumed time zone, goes in the freshness banner or the run notes, in its own words. The `week_over_week` key compares this week and last from the exports, with the days each rests on. Its figures are labelled "from this run's exports, not stored history" unless stored records were read.